**Must the system-prompt cache marker and the automatic breakpoint always share a TTL on the Claude API?**

They can differ in one direction. A 1-hour explicit marker on the system prefix followed by a 5-minute automatic entry for the conversation tail is allowed, since the longer lifetime comes first:

```json
"system": [
  {"type": "text", "text": "<static prefix>",
   "cache_control": {"type": "ephemeral", "ttl": "1h"}}
],
"cache_control": {"type": "ephemeral"}
```

Here the top-level field, which turns on automatic caching where the model and platform support it, keeps its 5-minute default. Reversing the lifetimes, with a 5-minute system marker and a 1-hour tail, violates the ordering rule. Matching TTLs are required in a different case: an explicit marker on the request's last block whose TTL differs from the top-level field's returns a 400.